While writing tests for a Compliance API client at a camping gear rental service, a QA engineer adds one case named "bad version header" and expects a single outcome. It should be split, because a wrong value and an absent header behave differently.

| `anthropic-version` in the request | Result |
| --- | --- |
| Empty value | 400 `invalid_request_error` from every endpoint |
| Value that is not an available version | 400 `invalid_request_error` from every endpoint |
| Header omitted | 400 `invalid_request_error` from some endpoints; the others process the request as version `2023-06-01` |

The omitted case is the harder one to notice. A request can succeed on one `/v1/compliance/*` endpoint under the older version while similar code fails on another. Her most useful test asserts that the client attaches an available version, such as `2026-10-21`, to every request it sends.